**Decision guide: what role should Claude Tag play in client work?**

Claude Tag lets a team mention @Claude in Slack and steer tasks together. Three cases from "The Claude Tag guide for startups" (November 13, 2026) show different roles it has taken when clients were involved.

**If an expert already has a plan, Claude can check it.** Valence works with the world's largest employers and offers Nadia, an AI coach. When an important client asked for an urgent product change, a Valence engineer laid out the fix in Slack. Claude identified additional changes, because the configuration existed in two spots, and the original fix would have been incomplete without them. Principal AI engineer Sameer Bansal said Claude "didn't just agree with the expert" and caught duplicated configuration, "the kind of thing humans lose track of."

**If it's unclear whether code is needed, Claude can help find out.** In a second Valence case, a client urgently requested a customization. Claude examined the code and, working with an engineer, established that it could ship with no code change. A teammate had the client's solution ready in under an hour.

**If some material is off limits, Claude can handle the surrounding work.** Moritz is an AI-native law firm promising contracts turned around the same day, compared with the three weeks or more that it cites as the industry standard. The firm runs intake, quoting, staffing and follow-up in Slack, giving each matter a thread and each client a channel. There, Claude Tag covers follow-up questions, reminders and status updates, and it can't access client documents or privileged conversations with the firm's lawyers.